**`klaviyo-ab-testing`**

`klaviyo-ab-testing` is one of the 12 skills in Klaviyo Skills – Automations.app, a plugin in the Claude plugin marketplace. Its listing gives it two jobs: designing Klaviyo tests and interpreting them. A test can concern a campaign, a flow, or a form, and the skill approaches each with a clear hypothesis and a decision rule.